**Claude started replying in a channel we had turned off**

*Q: A teammate sent `settings={"enabled": None}` from Python to "remove" the setting. Now Claude answers in that Slack channel. Doesn't null mean off?*

It means inherit. In the Claude Tag API (beta, Claude Enterprise organizations only), a setting sent as `null` makes the channel or workspace follow its inherited value again. If the channel stored `false`, clearing it can turn Claude on. Send `settings={"enabled": False}` to switch Claude back off there. The guest policy, which sets what Claude does while a Slack guest is present, carries the same risk: clearing a stored `restrict` can let Claude answer while a guest is in the channel. Check what will be inherited before you clear either one.